# Glossary: non-beta tool classes in the Anthropic Java SDK for the Claude API

Every class below works with `client.messages()`, the non-beta endpoint of the Claude API in Java. The entries are alphabetical.

**`CodeExecutionTool20260120`**: The code execution class that goes with programmatic tool calling, the feature in which code execution is allowed to call a tool.

**`CodeExecutionTool20260521`**: The code execution class that goes with Agent Skills, where it appears with `ContainerParams` and `SkillParams`. Only the date suffix separates it from the previous entry.

**`MemoryTool20250818`**: The memory tool, found in `com.anthropic.models.messages`. Its builder needs no setters:

```java
.addTool(MemoryTool20250818.builder().build())
```

**`Tool` and `Tool.InputSchema`**: The two types used for strict tool use. `InputSchema` is nested inside `Tool`. Neither has a `Beta` prefix, and strict tool use calls for no switch to `client.beta().messages()`.

**`ToolSearchToolRegex20251119`**: The regex tool search tool, also in `com.anthropic.models.messages`. Unlike the memory tool, it gets a type before `build()`:

```java
.addTool(ToolSearchToolRegex20251119.builder()
    .type(ToolSearchToolRegex20251119.Type.TOOL_SEARCH_TOOL_REGEX_20251119)
    .build())
```

**`WebSearchTool20250305`**: The web search class for three situations: models older than Claude 4.6, Vertex, and Foundry deployments that are hosted on Azure.

**`WebSearchTool20260318`**: The web search variant with dynamic filtering, imported from `com.anthropic.models.messages`. It covers Claude 4.6 and later models, and Fable and Mythos belong to that group. On Vertex or an Azure-hosted Foundry deployment, `WebSearchTool20250305` takes its place.